To get the Claude Desktop app's version onto your clipboard, display the version number and click it. The path to that number starts in a different menu on each platform: the **Help** menu on Windows, and the **Claude** menu in the menu bar on macOS. In both menus, the item to choose is **About Claude**.